Skill 6, "Adversity Response Planning", subtitled "The Adversity Feature", is one of the reference files of the scientific-problem-selection skill in the Bio-Research plugin. The plugin is part of Anthropic's knowledge-work-plugins repository on GitHub, where the file sits at `bio-research/skills/scientific-problem-selection/references/06-adversity-planning.md`. Its job is to help researchers prepare for the crises that it regards as inevitable in a project and to reframe those crises as opportunities.